Collecting the IDs of all message batches in Ruby doesn't require requesting successive pages by hand. Results from Claude API list methods arrive in pages, and the Anthropic Ruby SDK attaches an iterator to every list response that fetches more pages as the iteration calls for them. Indexing, as in `page.data[0]`, reads one item from the page already in hand. The iterator that crosses page boundaries is `auto_paging_each`.

```ruby
anthropic = Anthropic::Client.new
page = anthropic.messages.batches.list(limit: 20)

ids = []
page.auto_paging_each do |batch|
  ids << batch.id
end
puts(ids.length)
```